Not every request in a bulk job comes back with a message, and a bakery wholesaler's developer wants his morning report to account for all of them. His Rust tool asks Claude for shelf-card text for each pastry.

In the Anthropic Rust SDK's Message Batches API, each result line's `result` is a `MessageBatchResult` enum. He matches `Succeeded(result)` and `Errored(result)` by name. A catch-all arm covers requests that were canceled or expired, and `other.kind()` tells him which.

```rust
let id = line.custom_id;
match line.result {
    MessageBatchResult::Succeeded(result) => {
        println!("[{id}] {:?}", result.message.stop_reason);
    }
    MessageBatchResult::Errored(result) => {
        eprintln!("[{id}] {:?}", anthropic::ErrorEvent::from(&result.error).kind());
    }
    other => eprintln!("[{id}] {}", other.kind()), // canceled or expired
}
```

The `line` comes from looping over `batches.results(&batch.id)`. A succeeded request still needs its stop reason checked before the text is printed on a card.